**Reviewing an earlier turn's edits in Claude Code**

Up to 63 turns can be listed, page by page, when a person wants to see what a single past turn edited; those edits are taken from the session's messages and replace the working-tree view. In the file list, lockfiles, generated and test files count as noise, and they sit folded in a separate place until requested, as do files changed before the session began. A session lacking a git repository gets a message and no new pane, but an open one can still be closed. All this describes `/diff` in the `diff` mod.